The `mail.recipients` setting determines who receives email from risk detection, which flags risky agent sessions in self-hosted Claude Managed Agents. To drop off the list, ask an administrator to take your address out and apply the change. The list can't be left empty, because the server won't start that way. An administrator who wants no risk detection email sent to anyone removes the whole `mail` section from the settings file instead.